**Before I spend time on Anthropic's clinical-note-extract skill, I'd like to know how it gets tested. Is there a test set I can run myself, and how big is it?**

There is one, in `evals/note-extract/`. The evaluation for clinical-note-extract, a skill in the experimental Claude for Healthcare plugin, consists of 9 synthetic adversarial cases covering 15 trap types. A trap is a specific way extraction can go wrong, such as negation or unit confusion. Each gold field, meaning an expected correct answer, is tagged with the trap it tests, so accuracy can be reported per rule.

This command runs it:

```
bun evals/note-extract/scripts/cli.ts run
```

The results in the skill's README come from a single run, with N=1 per trap for most rows.